**Q: I'm not a programmer. Doesn't making a skill for Claude mean writing code?**

You don't have to be technical. Creating a Claude skill, a packaged way of doing a task that Claude applies automatically, is an act of description. You supply three things:

- **Format:** the shape the task needs, such as "three sections, wins, blockers, and priorities, each with at most three bullets."
- **Tone:** how it should read in your voice, such as "direct and factual, written for a manager to skim."
- **Example:** a real result you were happy with.

The finished skill hands all three to Claude in one move. You can describe the task to Claude, and it will build a properly formatted skill file. Skills require Code execution and file creation to be turned on.